A two-lawyer department at a software startup keeps its discussions in chat and its documents in shared cloud folders. The lawyers ask whether they must wire up other systems before a litigation assistant is of any use, and whether they could add a review platform later.

Anthropic's Litigation Counsel Plugin (`litigation-legal`, in the claude-for-legal repository) is designed to be useful with nothing connected. It ships with two general connectors in `.mcp.json`. Slack lets it search messages, read channels and find discussions. Google Drive lets it search, read and fetch documents.

Other systems are a later option rather than a requirement. If the team wants to pull from Relativity, DISCO, CLMs (contract lifecycle management systems) or email, integration skills can be added without changing the plugin's core architecture.